**Your S3 registration code meets a Google Cloud customer**

Code that already registers customers' Amazon S3 buckets for Enterprise Frontier Safeguards (EFS) on Claude Platform needs no new endpoint for a customer on Google Cloud Storage. Keep sending `POST /v1/organizations/external_storage` through the Admin API, and keep `user_profile_id` in it, set to this customer's user profile ID. Without that ID, other customers' data can end up in the bucket. Remove the `provider_config` whose type is `aws` and send the `gcp` `provider_config` in its place.